Claude's structured outputs feature makes a model's output follow a JSON schema, and its release status is stable on each of these platforms:

- Claude API
- Amazon Bedrock
- Amazon Bedrock (bedrock-runtime)
- Claude Platform on AWS
- Claude Models on Google Cloud (Anthropic managed)
- Claude Models on Google Cloud (Google managed)
- Microsoft Foundry

Google Cloud appears twice because the Anthropic managed and Google managed offerings are listed separately, and both carry the stable status.